A bootcamp student pastes the Claude Code install command into her terminal, presses Enter and sees nothing: no bar, no percentage. After a short wait she assumes that it froze and reaches for the keys to cancel.

She should let it run. The native install command for Claude Code shows no progress while it downloads, so a silent screen is normal. Once the installer finishes, she opens a new terminal window and checks the result:

```bash
claude --version
```

A working installation prints a version number. If the terminal instead reports `command not found` or `not recognized` for `claude`, the thing to check is her PATH, the list of folders where the shell looks for programs. Claude Code's "Verify your PATH" instructions cover that fix.